# Code review: a TypeScript helper that picks an output ceiling

The submitted function chooses the largest output that an application will request from a Claude model.

```typescript
function outputCeiling(isBatch: boolean): number {
  return isBatch ? 300_000 : 128_000;
}
```

**Comment 1: the synchronous branch is right for Claude Opus 5.5.** That model has a 1M-token context window and a 128K maximum output on the synchronous Messages API.

**Comment 2: batching alone does not unlock 300k.** On the Message Batches API, Claude Opus 5.5 reaches 300k output tokens only as a beta feature, with the `output-300k-2026-03-24` beta header. The function never looks for it.

**Comment 3: the model matters.** Nine models support the header: Claude Opus 5.5, Opus 5, Opus 4.8, Opus 4.7, Opus 4.6, Sonnet 5.5, Sonnet 5, Sonnet 4.6, and Haiku 5.5. Claude Opus 5.6 is not named in that list, so a model swap should not inherit the higher number unchecked.

**Suggested revision**, scoped to the one model this service uses:

```typescript
const BETA_300K = "output-300k-2026-03-24";

function outputCeiling(
  model: string,
  isBatch: boolean,
  betaHeaders: string[],
): number {
  if (model !== "claude-opus-5-5") {
    throw new Error(`No output limit recorded for ${model}`);
  }
  return isBatch && betaHeaders.includes(BETA_300K) ? 300_000 : 128_000;
}
```

The revision returns the higher value only when both conditions hold, and it refuses unknown models.

**Comment 4: consider a lookup.** The Models API exposes a model's limits and capabilities programmatically, Claude Opus 5.5 included. Querying it is an alternative to maintaining constants for each additional model by hand.